A graduate student uses a small tool on her laptop to render simulation plots, connected to Claude Code as a stdio server. A render is halfway done and she wants to quit Claude Code before leaving the lab.

She should hold off. The render is an MCP task, a long job that a Model Context Protocol (MCP) server runs itself, available in Claude Code v2.1.304 or later. A stdio server's process stops when Claude Code exits, which differs from a remote server, where a task keeps running after the exit.

Before quitting, she either lets the render finish or stops it by selecting it in `/tasks` and pressing `x`. The one exception is a server whose own documentation says that tasks continue after it stops, so that is worth checking for her rendering tool.